**Q: Kustomize user. Some Claude Enterprise MCP tunnel maintenance procedures only have Helm and Docker Compose steps. Which set is mine?**

Use the Helm steps. For installs managed through `kubectl apply`, which includes Kustomize, or through Argo CD, the Helm instructions apply anywhere your tool has no instructions of its own. Unless a step says otherwise, Helm commands use `values.yaml` and the name `mcp-tunnel`, and an install with another install name swaps that name in for `mcp-tunnel`.

One procedure doesn't carry over. Every `kubectl apply` install uses the "Your own server certificate" option, so skip the check that the server certificate renews automatically and renew it yourself.